**Can the tool be renamed or given a schema?**

A developer might want to label Claude's persistent file store `notes` and describe its parameters by hand. Neither step applies. The name is fixed, and an Anthropic-provided tool takes no input schema from you. The full declaration in a Claude API request is this:

```json
{"type": "memory_20250818", "name": "memory"}
```

This entry turns on the memory tool, available on all Claude 4 and later models. Its `name` must read exactly `memory`, and the client-side handler for the commands is written separately.